**Q: Which Enterprise Admin Console field stops developers from overriding our sandbox read restrictions in Claude Code? I can't find one.**

The console can't set the key you need. Set `sandbox.filesystem.allowManagedReadPathsOnly` to `true` in the computer's managed settings instead. Without it, a developer can add paths to `sandbox.filesystem.allowRead` in their own Claude Code settings, and sandboxed commands can then read those paths despite your denials. With it, the developer's `allowRead` no longer overrides `sandbox.filesystem.denyRead` or your `Read` deny rules. There's one important exception: don't set `allowManagedReadPathsOnly` if you use the console's **Block reads outside working directories** setting, because with the key on, that setting doesn't reach sandboxed commands.